`stop_reason: "refusal"` is what the Messages API returns when a safety classifier on Claude Fable 5 (`claude-fable-5`) declines a request. Claude Fable 5 runs these classifiers at two points: on the request itself and during response generation. An application detects the outcome by reading the `stop_reason` field of the response:

```json
"stop_reason": "refusal"
```